**Q: Could someone show me a complete MCP mock file? I learn best from examples. My server is called `tracker` and the tool is `create_issue`.**

For a Claude Code plugin tested with `claude plugin eval`, save this as `evals/mocks/tracker/create_issue.md`:

```markdown
---
expect:
  title: string
  priority: [low, medium, high]
---

Created issue #4821: {{input.title}}
```

The folder name, `tracker`, matches the server's name in your plugin's MCP configuration, and the file name matches the tool. The frontmatter's `expect:` block checks the input Claude sends, here the `title` and `priority` fields. A call that violates it aborts the run with score 0. The body is what Claude receives as the tool's result, with `{{input.title}}` replaced by the title from the call.